Restraining Claude Code usage on Claude Platform can mean two things: bounding the tool as a whole, or bounding each person. For the whole, an admin opens `platform.claude.com/spending/rate-limits`, the Rate limits area of the Claude Console, and caps the portion of the organization's limits that Claude Code may take, since its usage has separate rate limiting. For each person, the answer is a per-user monthly spend limit, a feature that only the automatically created Claude Code workspace supports.